**Questions and answers about debugging a model with audit-xls**

*What is audit-xls, and what wording brings it into play?*
It is a skill in the earnings-reviewer agent plugin of Anthropic's GitHub repository anthropics/financial-services, written to audit spreadsheets for formula accuracy, errors and common mistakes. Some triggers describe a symptom: "model won't balance" and "something's off in my model". Others request a review: "debug model", "model check", "model review", "sanity check this", "QA this spreadsheet", "audit this sheet", "check my formulas" and "find formula errors".

*What happens if the balance sheet is off?*
In a whole-workbook ("model" scope) audit, the test is Total Assets = Total Liabilities + Equity for every period. On a failure, the skill tells Claude to quantify the gap per period and trace where it breaks, because "nothing else matters until this is fixed". Related tests check that prior retained earnings plus net income minus dividends gives current retained earnings, and that goodwill and intangibles in an M&A model flow from acquisition assumptions.

*Is a circular reference always a mistake?*
No. According to the skill, interest → debt balance → cash → interest is commonly an intentional loop in leveraged buyout (LBO) and 3-statement models. An intentional loop calls for confirming that an iteration toggle exists and works. An unintentional one is traced, with a flag on how to break it.

*Which results count as unreasonable?*
The skill flags unexplained revenue growth over 100%, margins outside industry norms, projections that ramp unrealistically in out-years (a hockey-stick), and EBITDA compounding to absurd amounts by Year 10. It raises a yellow flag when terminal value exceeds roughly 75% of enterprise value in a discounted cash flow model. Models that break at 0% or negative growth or negative EBITDA, or where leverage goes negative, are flagged as well.